**Design note: reusing uploaded files across Messages API and Managed Agents workloads**

Our application sends the same product manuals and screenshots to Claude many times. The Claude Files API lets us upload each one once and refer to it afterward by its `file_id`. It is available on every model, so the feature itself does not restrict our model choice, although a given file type works only on models that support that type.

**References in the Messages API.** A `file_id` goes in a `document`, `image` or `container_upload` content block. The block must suit the file. Placing a screenshot in a `document` block returns a 400 error for an invalid file type, so our database will record each file's type next to its ID.

**References in Managed Agents.** Sessions can receive an upload in two ways. One is a session resource mounted in the sandbox under `/mnt/session/uploads`, which is read-only. The other is a `file_id` inside an `image` or `document` block of a `user.message` event.

**Size.** Acceptance at upload does not mean that a file fits in a prompt. A file larger than the context window triggers a 400 error, as a 500 MB plain text file would in a `/v1/messages` request. Very large text sources will be divided before we reference them there.

**Cost.** The file operations are free: upload, download, list, metadata retrieval and delete. File content that a Messages request uses is billed as input tokens. Referencing a manual by ID saves us from re-uploading it, but our estimates still count its content as input tokens in the requests that use it.